An intervention whose `intervention_type` is "drug" or "biologics" triggers its own regulatory research in Anthropic's clinical-trial-protocol skill, and any other type skips it. While that research runs, the user should be kept aware of what is happening, so Claude is instructed to report each database query and each document review. A document review is announced in this format:

```
📄 Reviewing [TYPE]: [name/number]...
```

In the skill's research reference in anthropics/healthcare, this conditional step is numbered 2.2 and named Drug/Biologics-Specific Regulatory Research.